**Q: Autocomplete shows `UserProfileID` on `MessageCreateParams`. What goes in there, and where does the value come from?**

That property takes the id of a user profile. Profiles in the Claude API C# SDK are handled through `client.UserProfiles`, which offers three methods: `Create(...)` makes a profile, `Retrieve(id)` fetches one by its id, and `List()` lists them. Take the profile id that comes back and pass it as `UserProfileID` when you build the message request. Note the spelling, with a capital `ID` at the end.

User profiles are non-beta, so the request goes through `client.Messages.*`, and the `MessageCreateParams` to use is the one in `Anthropic.Models.Messages`.